**I'm new to handling subpoenas. After the claude-for-legal triage runs, what does it tell me to do right away?**

The memo template of Anthropic's subpoena-triage skill includes an immediate-actions checklist with six items:

1. Whether a legal hold has been issued. If not, run this with the subpoena's scope:

```
/legal-hold [slug] --issue
```

2. Whether outside counsel is engaged, and who.
3. The date of the scheduled meet-and-confer.
4. Whether a matter has been created in the log, which the template says is usually yes for anything above the smallest third-party documents subpoena.
5. An insurance or cost-shifting analysis, if the burden is large.
6. Internal escalation, naming who receives it.